**Briefing: metric and discovery tools in the dbt plugin for Claude**

*Subject.* The dbt plugin, listed in the Claude marketplace at claude.com/marketplace/plugins/dbt.

*Stated purpose.* The listing presents the plugin as a way to make dbt a native part of an AI workflow. It claims three kinds of help, delivered faster and with full context and less friction: understanding your project, shipping changes, and answering questions from your data. Two groups of seven tools each line up, by name, with the last and the first of those aims.

*Tools for data questions.* Three names mention metrics: `list_metrics`, `query_metrics` and `get_metrics_compiled_sql`. Two mention dimensions: `get_dimensions` and `get_dimension_values`. The group is completed by `get_entities` and `list_saved_queries`.

*Tools for understanding a project.* The discovery group covers several kinds of project content. For lineage there is `get_lineage`, and for sources there is `get_all_sources`. Macros are covered by `get_all_macros` and `get_macro_details`, exposures by `get_exposures` and `get_exposure_details`, and seeds by `get_seed_details`.

*Naming patterns.* Every tool in the discovery group starts with `get_`. The metric group mixes three prefixes: `list_` appears on two tools, `query_` on one, and `get_` on four. Among the discovery tools, three names end in `_details`, for macros, exposures and seeds.

*Limits.* The listing names these fourteen tools without showing their inputs or outputs, and the benefits described above are the listing's own claims.